**`source.type` on a citations `document` block. What value for which input?**

In the Claude API, that field tells the request how the document's content is delivered. For plain text and PDF documents the values are:

- `"text"`: plain text written inline in the request.
- `"base64"`: a PDF encoded as base64 and embedded in the request.
- `"url"`: a PDF that lives at a web address.
- `"file"`: a file previously uploaded through the Files API, referenced by its `file_id`. This covers both plain text files and PDFs.

A fifth value, `"content"`, marks a custom content document, which holds a list of content blocks that you provide. Whichever value you use, citations are switched on with `"citations": {"enabled": true}` on the `document` block itself, next to `source`.